**Estimating a monthly bill**

Before approving a feature that summarizes family letters, the owner of a genealogy site wants a dollar figure. The developer expects 30 million input tokens and 5 million output tokens a month on Claude Opus 5.6.

Prices are quoted per million tokens (MTok):

| Item | Claude Opus 5.6 price |
| :---- | :---- |
| Input | $4 / MTok |
| Output | $20 / MTok |
| 5-minute cache write | $5 / MTok |
| 1-hour cache write | $8 / MTok |
| Cache read | $0.20 / MTok |

At base rates, the estimate is $120 for input plus $100 for output, or $220. Users can wait a while for these summaries, so the Batch API is worth considering: it takes 50% off input and output, bringing the same volume to $110. If many requests repeat the same instructions, prompt caching also matters, since a Claude Opus 5.6 cache read costs $0.20 per MTok against $4 for ordinary input.